An engineering manager at a game studio keeps a wiki page titled "Models we actually run," and new hires copy IDs from it whenever they start Claude Code. She wants those models to appear directly in the menu that opens with `/model`.

Claude Code's `modelPicker` setting lists the models that the `/model` picker offers, in the order written and under labels she chooses. Her rows can follow the built-in lineup or stand instead of it. The key is unset by default, in which case the picker shows the built-in lineup. It requires Claude Code v2.1.242 or later.

```json
{
  "modelPicker": {
    "options": [
      { "model": "us.anthropic.claude-opus-4-8", "label": "Opus (production)" }
    ]
  }
}
```

This adds one row after the built-in models; `"replaceBuiltInOptions": true` would hide them. The key is read from managed settings, `--settings` and user settings, not from project or local settings.